Many models become confused or lose track of what they were doing once a task has run long enough, according to Scott Wu, who leads Cognition, the company that builds the AI software engineer Devin. Asked by Anthropic what suits Claude to autonomous, long-horizon work, he started with this problem and named no particular version in his answer: "Claude models have been ahead of the curve at being able to follow through and consistently work on a longer-running task."